An interrupted Claude Code update download is handled by running the update again or setting the proxy, and the messages are `Download timed out: exceeded the total deadline` and `The connection dropped while downloading the update`. Running `claude update` from the shell answers a red `Auto-update failed · Run claude doctor` in the session footer. Repeating `claude install` or `claude update` is the response to `Release verification failed for Claude Code`.